**Enterprise Search digest with nothing connected: what happens?**

When no sources are connected, the digest skill in Anthropic's Enterprise Search plugin tells Claude to guide the user through what is missing. Claude is to explain that a digest needs at least one connected source and to point the user to their MCP settings, where tools are added. The skill supplies this wording:

```
To generate a digest, you'll need at least one source connected.
Check your MCP settings to add ~~chat, ~~email, ~~cloud storage, or other tools.
```

The names with double tildes are the plugin's placeholders for tool categories, here chat, email and cloud storage.